Prices, context window size and model IDs tell a developer how to call Claude Haiku 4.5, but they say nothing about safety testing. Anthropic documents the safety evaluations for this model, together with the decisions about its deployment, in a dedicated publication. That publication is called the system card, and the one for Claude Haiku 4.5 can be read at https://www.anthropic.com/claude-haiku-4-5-system-card.